An agent on the Claude API might need to read through many search results to learn one answer. If the main model needs only that answer, the step can run in a nested loop, perhaps on a cheaper model, that keeps the heavy tool results to itself and returns one line. If the main model's judgment depends on seeing the intermediate material, the step should stay in the main loop. The nested loop also begins with a new prefix, with none of the parent's cache. This pattern is the subagent.